**Decision record: how Zingage chose its Claude model**

**Context.** Zingage, a healthcare startup in North America, automates back-office operations for home-based care agencies in private pay, Medicaid, hospice, and skilled nursing. Anthropic's case study puts its reach at 400+ home care agencies, with the Claude Platform supplying the reasoning layer for its agents.

**Options evaluated.** Zingage tested both Claude Sonnet 4.5 and Claude Opus 4.5.

**Finding.** For the majority of Zingage's workflows, Sonnet offered the best balance of cost, quality, and latency.

**What stood out.** The case study names two strengths and attributes them to Claude rather than to one of the two versions.

1. *Structured tool calling.* This gave Zingage the precision to orchestrate across an electronic medical record (EMR), a phone system, and multiple communication channels while keeping protected health information (PHI) properly contained.
2. *Contextual reasoning.* Zingage could build agents that weigh real tradeoffs, such as whether to contact a dementia patient's family or to restaff silently, rather than defaulting to the most common response. CEO Victor Hunt said, "The reasoning capability meant we could give our agents genuinely complex, ambiguous situations and trust that they would navigate them sensibly."

**Consequence for the team.** Hunt described a shift in where problems came from: "When the underlying reasoning is strong, the weakest link quickly becomes the instructions you give it." By his account, this pushed Zingage to get much more rigorous about documenting workflows and edge cases, which ultimately made the whole system better.